**Q: A colleague told me the disease overview in Anthropic's clinical-trial-protocol skill goes beyond biology and even gets into economic costs. Is that true?**

Your colleague is correct. Economic costs are part of disease burden, one of five topics in the Disease/Condition Overview. That overview is subsection A of the Background (Section 2.2) in the clinical-trial-protocol skill from Anthropic's healthcare plugin, with a 50-line target. It covers:

- Disease definition, classification and pathophysiology
- Natural history and disease progression
- Epidemiology: prevalence, incidence, demographics and risk factors, with citations from the skill's Step 1 research
- Disease burden: mortality, morbidity, quality-of-life impact and economic costs
- Diagnosis: diagnostic criteria, staging systems and biomarkers